**`already_member` and `invite_already_exists` errors**

`already_member` and `invite_already_exists` are two error codes from the Claude API's Create Invite endpoint, `POST /v1/organizations/invites`. Both use HTTP status 400 and appear in `error.details.error_code`. `already_member` means the email address already belongs to a user in the organization, and the error message names that user. `invite_already_exists` means a pending invite already exists for the email address, and the message names that invite.